A librarian experimenting with Claude wants it to open an online catalogue, read what is on the page, locate a title and return to the previous page. She asks which commands cover those jobs.

Four actions of the browser tool in `browser-use-demo`, from Anthropic's claude-quickstarts repository, apply. `navigate` goes to a URL, and it moves through history when given "back" or "forward"; it requires `text`. `get_page_text` extracts all text content from the page. `find` searches for text and highlights the matches, and it also requires `text`. `read_page` returns the DOM tree, the structure of the page's elements, with element refs, the identifiers that other actions use for targeting. That tree can be filtered:

```
text="interactive"
```

All four are web-specific actions that computer use, which controls a general desktop, does not offer.